A staff engineer at a logistics company has been asked to rethink how her team hands work to AI coding agents. She would rather watch someone who has already built such a system explain it than piece one together from scratch, and her calendar leaves no room for a scheduled event.

"Plan First, Ship Faster: How CodeRabbit Built Agent Orchestration on Claude" fits both needs. It is an on-demand webinar on claude.com, so she can watch it when she has time. David Loker, VP of AI at CodeRabbit, shows how the company's orchestration system works and what builders can learn from its architecture. That system is a layer built on Claude that turns vague requirements into structured, reviewable plans before coding agents start executing. Brittney Tong (Growth GTM) and Ethan Dixon (Applied AI), both of Anthropic, are also featured speakers.